**What `POST /v1/organizations/plugins` returns and serves**

`POST /v1/organizations/plugins` in the Claude Enterprise Plugins API creates a plugin from its first build, and that build becomes the served version. The response's `latest_version_id` carries the version's ID, which a release pipeline should keep. Including `marketplace_id` uploads into that marketplace, while omitting it uses the library marketplace. Being served is not the same as being available: the new plugin inherits its marketplace's default installation setting, `not_available` unless someone has set one.